The state of the calling thread can rule a call out when a client rebuilds its pending work in a Claude Managed Agents session with async tools (beta). One case is a thread that takes no more input, which is a `terminated` thread. The other is an idle thread whose calls the server will close on its next run. You recognize that one by `retries_exhausted` on its newest `session.thread_status_idle` event, tied to the thread through `session_thread_id` (`sessionThreadId` in Java, `sessionThreadID` in PHP, `SessionThreadID` in C# and Go).